The AWS CDK stack in riv2025-long-horizon-coding-agent-demo, an archived Anthropic repository from the AWS re:Invent 2025 demo, runs in the default VPC, which its infrastructure README calls the "simplest setup". Mount targets for EFS, the persistent file system, are placed in private subnets. The ECS tasks that run the agent's container can access the internet, which they need for the Anthropic API. A security group restricts EFS access to those ECS tasks only.